A sector analyst at a long-only fund covers more companies than she can read closely. Every week brings new filings, call transcripts and broker notes, and she also wants to check what her own firm wrote about these companies in past years. Anthropic's guide "The AI investment firm" addresses this in its part on front-office research and diligence. It describes analysts and deal teams working with Claude as the first reader across their coverage universe, meaning the full set of companies and deals they follow. The material the guide names for that first read is filings, transcripts, broker notes, expert calls, data rooms and the firm's own research history. For this analyst, Claude reads the incoming documents and the firm's earlier research first, and she works from there.